**Does Anthropic's Sales plugin just draft suggestions, or can it actually change my CRM and send things?**

It can act. In version 2.0 of Anthropic's Sales plugin (from anthropics/knowledge-work-plugins), skills can update CRM records, create email drafts or send email, post to chat and book meetings when you ask them to. They do this within the permissions of each connector, meaning the link to a tool such as your CRM, email or calendar.

Changes that a skill comes up with on its own are treated differently. If a skill suggests a change you did not ask for, it shows you that change first, along with the evidence behind it.